# How the sample `code-standards` skill divides its content

The plugin-dev plugin in the GitHub repository anthropics/claude-plugins-official contains a plugin-structure skill, whose standard plugin example is a made-up Claude Code plugin named `code-quality`. One of that plugin's skills, `code-standards`, spreads its guidance over two files. The main file, `skills/code-standards/SKILL.md`, carries the core rules, and its last section sends the reader to `references/style-guide.md` for comprehensive style guides by language.

`SKILL.md` opens with YAML frontmatter, a block of metadata between two `---` lines. It has three fields:

```markdown
---
name: Code Standards
description: This skill should be used when reviewing code, enforcing style guidelines, checking naming conventions, or ensuring code quality standards. Provides project-specific coding standards and best practices.
version: 1.0.0
---
```

The name is `Code Standards`, the version is `1.0.0`, and the description starts by listing the situations in which the skill should be used.

The reference file goes into detail for two language groups. For JavaScript and TypeScript, variables are declared with `const` by default, with `let` when a value has to be reassigned, and never with `var`. Functions are written as function expressions for consistency, as in `const calculateTotal = (items) => {...}`, and async/await is preferred to promise chains.

For Python, the guide orders imports in three groups: the standard library first, third-party packages second and local modules last. Every function signature carries type hints, and the guide's example is `def calculate_average(numbers: list[float]) -> float:`.

Three more languages are handled by pointers alone. The style guide refers Go to `references/go-style.md`, Rust to `references/rust-style.md` and Ruby to `references/ruby-style.md`.